**Q: `/code-review ultra` says there's nothing to review, but I definitely wrote code today. What's going on?**

The diff against your base is empty, so ultrareview, Claude Code's research preview cloud code review, refused to run. The base is the branch or commit your changes are compared with, and the refusal names the one it used. It also identifies your situation. You might be on the base branch itself with nothing uncommitted, for example, or on a branch whose commits are all part of the base already.

The message suggests a way out for your case, such as switching to the branch that holds your work, staging or committing local edits, or passing a different base:

```text
/code-review ultra develop
```